`tools` is an array in a Claude Messages API request, and an entry in it can define a tool with a `name` and an `input_schema`. The schema has `"type": "object"`, a `properties` map in which each property has a `type` and a `description`, and a `required` list. Anthropic's beta example requires `location` and leaves `unit` optional.

```json
"tools": [
  {
    "input_schema": {
      "type": "object",
      "properties": {
        "location": {"description": "The city and state, e.g. San Francisco, CA", "type": "string"},
        "unit": {"description": "Unit for the output - one of (celsius, fahrenheit)", "type": "string"}
      },
      "required": ["location"]
    },
    "name": "name"
  }
]
```